Yuki is writing a locally installed music-cataloging app that connects to Model Context Protocol (MCP) servers and receives the login result on port 3000 of the user's machine. She needs a model for the JSON file that describes her app.

That file is a Client ID Metadata Document, hosted at the HTTPS URL that serves as the app's `client_id`. The MCP authorization specification (version 2026-07-28) gives this example for a native client:

```json
{
  "client_id": "https://app.example.com/oauth/client-metadata.json",
  "client_name": "Example MCP Client",
  "client_uri": "https://app.example.com",
  "logo_uri": "https://app.example.com/logo.png",
  "redirect_uris": [
    "http://127.0.0.1:3000/callback",
    "http://localhost:3000/callback"
  ],
  "application_type": "native",
  "grant_types": ["authorization_code"],
  "response_types": ["code"],
  "token_endpoint_auth_method": "none"
}
```

The minimum required properties are `client_id`, `client_name` and `redirect_uris`. Yuki substitutes her own domain and app name, and makes sure `client_id` equals the file's URL exactly.